**How removing a Plugin installation setting works in the Claude Plugins API**

A Plugin owned by an organization can carry installation settings at two levels. One setting can apply to the whole organization, and separate settings can belong to individual RBAC Groups, which are groups of the organization's members. The Plugin's marketplace also supplies a default installation setting, which the Plugin inherits when it has no organization-wide setting of its own.

The Remove Plugin Installation Setting endpoint deletes one of the Plugin's own settings per call:

```
DELETE /v1/organizations/plugins/{plugin_id}/installation_settings/{target}
```

Two path parameters identify what is deleted. `plugin_id` is the Plugin's ID and begins with `plugin_`. `target` says whose setting is removed: the literal word `organization` selects the organization-wide setting, and an RBAC Group's ID, which begins with `rbac_group_`, selects that group's own setting.

The result depends on the target. When `organization` is removed, the Plugin returns to its marketplace's default installation setting, and every group's setting for that Plugin stays where it was. When a group's setting is removed, the members of that group fall back to the Plugin's organization-wide setting or to the settings of the other groups they belong to.

The endpoint is part of the Plugins API, which only Claude Enterprise organizations can use. Claude Platform (Claude Console) organizations have no access to it, and neither do organizations with HIPAA readiness enabled.